`127.0.0.1` is the address of the local server that `ant beta:sessions connect --web` (`ant` CLI 1.32.0 or later) starts in order to serve the Claude Console's session viewer for a Claude Managed Agents session. The server stays up until you press Ctrl+C and accepts no connections from other machines. A machine with no browser therefore has to use the terminal view, without `--web`. The page sends its requests only to the local `ant` process, which makes the API requests, so your credentials never leave the CLI.